**Q: Finance is asking whether the Priority Tier capacity we committed to follows us when we leave Claude Opus 4.6 for Claude Opus 5.6. I assumed a newer Opus would be covered. Right?**

That assumption doesn't hold, because Claude Opus 5.6 doesn't support Priority Tier. If your organization has a commitment, plan capacity for your Claude Opus 5.6 traffic separately, and don't count on the commitment for those requests.

The same point applies to teams whose starting model is Claude Opus 4.8, 4.7, 4.5 or 4.1. It belongs on the migration checklist even when all your test requests to `claude-opus-5-6` succeed, since it affects capacity planning.